# Change request: quarterly access cleanup through Terraform

This request covers five removals made with the Anthropic Terraform provider's organization resources, which work through the Admin API.

**1. A developer leaves the research workspace.** Destroying her `anthropic_workspace_member` removes her from that workspace. Approved.

**2. An organization admin should also leave it.** Declined. Admins and billing members hold a role in every workspace already, and the API refuses both to add and to remove them. The member resource suits organization roles like user or developer.

**3. A service account loses access to two workspaces.** Destroying `anthropic_workspace_service_account` removes it from the research workspace. The second target is the default workspace, where destroy merely sets the role back to `workspace_user`. Approved, noting that the account remains there.

**4. A federation rule is switched off for research.** Destroying `anthropic_federation_rule_workspace` disables the rule in that workspace, except when the rule has `applies_to_all_workspaces` set to `true`, in which case it remains enabled. Held until that setting is confirmed.

**5. An obsolete service account is retired.** Destroying `anthropic_service_account` archives the account and its service account keys for good. The same permanence applies to `anthropic_workspace` with its Developer API keys, `anthropic_federation_issuer` and `anthropic_federation_rule`, whereas `anthropic_telemetry_destination` is deleted. Some resources carry deletion protection, enabled by default, which makes destroy fail with an error while it's on. Needs owner sign-off.

**Out of scope for Terraform.** The requester also asked about pending invites, Developer API keys and a usage report. Those parts of the Admin API are called directly. Besides the types named above, the organization resources covered here include `anthropic_external_key` for encryption keys.